The QuickDesign skill's edit-not-regenerate rule tells Claude to modify a user's avatar photo rather than prompt for a freshly composed frame. The skill applies the rule at the `nano-banana-2` image stage, not at the later Seedance video stage. Its stated reason is timing: "by the time Seedance runs, the aesthetic is already locked." Seedance derives its first frame from the edited image, so the look is decided when that image is made.